Your Docker Compose hosts may have no first host left once you have removed an install from a Claude Enterprise MCP tunnel to make room for a certificate authority (CA). In that case, start by getting new tokens and setting up a Docker Compose host against the same tunnel and routes, skipping **Create a tunnel and its tokens**. Bringing a removed install back otherwise consists of adding the cluster or adding each host. On either path, don't put a revoked CA back into use.